**The Windows message loop in a Zoom Meeting SDK application**

A message loop is code that repeatedly retrieves pending Windows messages and dispatches them. The Windows Meeting SDK skill in the partner-built Zoom plugin for Claude marks this loop as critical for any program built on the Zoom Meeting SDK for Windows. Its reasoning is that the SDK delivers async callbacks through Windows COM/messaging. If `PeekMessage()` is never called, the messages sit in the queue without being retrieved or dispatched, so no callback ever runs.

The skill's example entry point shows where the loop belongs:

```cpp
int main() {
    CoInitialize(NULL);

    LoadConfig();
    InitMeetingSDK();
    AuthenticateSDK(sdk_jwt);

    MSG msg;
    while (!g_exit) {
        while (PeekMessage(&msg, NULL, 0, 0, PM_REMOVE)) {
            if (msg.message == WM_QUIT) {
                g_exit = true;
                break;
            }
            TranslateMessage(&msg);
            DispatchMessage(&msg);
        }
        std::this_thread::sleep_for(std::chrono::milliseconds(100));
    }

    CleanSDK();
    CoUninitialize();
    return 0;
}
```

COM is initialized first. The program then loads its configuration, initializes the SDK and authenticates with a JWT before it enters the loop. Once the loop ends, it cleans up the SDK and uninitializes COM.

Two loops are nested. The inner one processes all pending messages: `WM_QUIT` sets `g_exit` and breaks out, while any other message is translated and dispatched. The outer one repeats until `g_exit` is true, pausing for 100 milliseconds after each pass to avoid busy-waiting.

Leaving the loop out produces misleading failures, according to the skill. Authentication times out even with a valid JWT, joining a meeting times out, and no callback events fire. The result resembles a network or auth problem, but the cause is the missing message loop, and adding the loop is the fix.